At a ham-radio club, a member keeps a small Python terminal program that chats with Claude between contacts. After each question the cursor sits still, and then the whole answer lands at once. She wants the reply to scroll out as Claude produces it.

The Anthropic Python SDK does this with `client.messages.stream(...)`, opened in a `with` block. The resulting `stream` object has a `text_stream` attribute, and looping over it yields the text piece by piece:

```python
client = anthropic.Anthropic()

with client.messages.stream(
    max_tokens=1024,
    messages=[{"role": "user", "content": "Hello"}],
    model="claude-opus-5-6",
) as stream:
    for text in stream.text_stream:
        print(text, end="", flush=True)
```

Printing with `end=""` keeps the pieces joined without extra newlines, and `flush=True` makes each piece appear immediately. The model in this example is `claude-opus-5-6`.